**`/fast` in Claude Code fails with "is not in your organization's allowed models". What does a model list have to do with fast mode?**

Turning fast mode on can change your model. On the Anthropic API, for instance, `/fast` moves you from most models without fast mode to Opus 5.5 by default. If your organization's `availableModels` allowlist leaves out the model that `/fast` would switch to, Claude Code refuses with that message.

A way around it exists when the allowlist includes a model that supports fast mode. Get your session running on that model first, using `/model`, and then run `/fast`. It enables fast mode on the current model and makes no switch.